`[Monitor only]` is the marker that the regulatory-legal plugin's customize skill, in Anthropic's claude-for-legal repository, uses in place of deletion. The skill's guardrail for Claude is "Never delete a section." If a user wants to "drop" a regulator from the profile, Claude is to offer the `[Monitor only]` marker and explain that monitoring keeps the feed in the archive but pulls it out of the active digest.